Ten is the ceiling on how many OpenTelemetry collectors one organization can register with the Claude API. Disabling a registration does not free a slot: an organization with seven enabled and three disabled entries has already reached the limit. The limit applies to telemetry destinations, which are created through the beta endpoint `POST /v1/organizations/telemetry_destinations` and whose initial state after creation is `enabled`.